Anthropic Go SDK versions 1.65.0 and 1.66.0 both came out on 2026-08-19. In 1.65.0, the Files API and the Skills API reached general availability (GA), and the SDK added toolsets for computer use and browser use. Version 1.66.0 concentrated on Claude Managed Agents, adding web search configuration and memory for self-hosted sandboxes.